When Anthropic flags a message for an organization to review, the organization can retrieve it, with its request and its response, through the Claude platform's beta Compliance API. One condition applies: for a message recorded with a user profile, the call must carry the profile's ID in the header `anthropic-user-profile-id`. The endpoint for this is Get Review Item, a GET on the item's `item_id`.

```
GET /v1/compliance/review/items/{item_id}
```